**`plugins().list` and `plugins().delete` in the Anthropic Rust SDK**

`client.organization().plugins().list(PluginListParams)` in the Anthropic Rust SDK sends `GET /v1/organizations/plugins`, and awaiting it returns `Page<Plugin>`, a page of the organization's plugins. Its sibling `client.organization().plugins().delete(PluginDeleteParams)` sends `DELETE /v1/organizations/plugins/{plugin_id}` for the plugin named by `{plugin_id}`. The delete call has its own return type, `DeletedPlugin`, rather than `Plugin`.

```rust
// params: PluginListParams
client.organization().plugins().list(params).await
```